**Q: Claude wrote a workflow script for me and the first thing in it is `export const meta`. What is that for? And why are there `phase("...")` calls scattered around?**

Both organize the run. A dynamic workflow in Claude Code is a JavaScript orchestration script that Claude writes and the Workflow tool executes. The declaration has this shape:

```javascript
export const meta = {name, description, phases}
```

It states the workflow's name and lists its phases, and the progress UI groups the agents under those phases. A `phase("...")` call in the body marks which phase the agents after it belong to. In a fact-checking workflow with extract, verify, skeptic and report stages, for example, `meta` would declare the four phases, and a `phase("...")` call ahead of the verifiers would file them under the verify phase.